**`client.models.list()` and `client.models.retrieve()` without `betas` (Claude Python SDK)**

`client.models.list()` and `client.models.retrieve()` are the non-beta Models methods of the `anthropic` Python package. In the release for Claude API version `2026-10-21` they have no `betas` argument: supplying one results in a `TypeError`, and a type checker marks the call as well. The `betas` key has also left `anthropic.types.ModelListParams`. Beta headers now go through `client.beta.models`.

```python
# Before
page = client.models.list(betas=[beta])

# After
page = client.beta.models.list(betas=[beta])
```